**Q: I get "No such file" from my nf-core pipeline. My samplesheet uses relative paths, and I suspect I should be writing full paths instead. Is that the recommended fix?**

It is. For "No such file" errors, the nextflow-development skill's troubleshooting reference, which ships in the bio-research plugin in Anthropic's knowledge-work-plugins repository, says to use absolute paths in the samplesheet, and it puts the words "absolute paths" in bold. Rewrite the relative entries as full paths.

The reference gives a second check as well: verify that the files really exist by listing them.

```bash
ls /path/to/file
```

Here `/path/to/file` stands for a path taken from your samplesheet.